`programs.efs.status`, spelled `Programs.Efs.Status` in the C# and Go SDKs, reports the standing of an end customer whom a platform marked as eligible and serves with zero data retention (ZDR). Checking it on a schedule is necessary because Anthropic can decline or withdraw ZDR, and the ZDR workspace might go on serving that customer without an error. The field has a gap: some refusals never appear in it. A platform therefore also stops ZDR any time Anthropic tells it to.